**How Anthropic Organizes Claude for Financial Firms**

Anthropic's guide "Claude for the financial industry" says Claude comes in two forms. The first is a set of products that teams use directly: Claude Chat, Claude Cowork, Claude Code and the Microsoft 365 add-ins. The second is the Claude Platform, meant for firms that build and run their own applications and agents.

The guide also sorts three of the direct-use products into pillars, each matched to an audience. Chat is for every knowledge worker and covers policy and memo drafting, research synthesis, and email and client communications. Cowork is for business operators and analysts, with humans in the loop, and covers deal room prep, KYC (know-your-customer) and onboarding, and portfolio and ops reviews. Code is for engineers and quants, and covers legacy COBOL and Java migration, quant notebooks and models, and test and review automation.

Claude Chat has the broadest audience of the three. It is the Claude web and desktop app at Claude.ai, a chat interface for conversational drafting, research and analysis that runs in the browser, on desktop and on mobile. Anthropic says it is often the first place a new user starts. An analyst might, for example, use it to summarize an earnings transcript or to pressure-test a thesis before a memo goes to the committee.

Claude Code serves technical teams such as quantitative researchers, data engineers and platform teams building internal tools. It is a command-line interface that runs in the terminal or an IDE for agentic coding inside a repo, meaning building, refactoring and testing. According to Anthropic, finance firms use Claude Code to write and audit quantitative code, including trading logic and data pipelines under version control.